**Q: We updated Claude Desktop on 3P and I'm seeing the same conversation hit our inference provider again after an answer. What's causing the extra tokens?**

One cause is the memory check. In Claude Desktop 20.24353.0 or later on third-party (3P), Claude checks after an answer whether to save something to its memory files, the short Markdown notes about a user's preferences, project context, and corrections. Each check sends the conversation to your inference provider again, which uses more tokens.

To avoid the cost, turn off memory. An administrator can do that for everyone by adding `mcp__memory` to `disabledBuiltinTools`, which stops Claude from reading or saving notes in tasks, chats, and scheduled tasks.